Two sets of containers now serve a textile mill's loom-status assistant, and the newer set has passed every check. The developer has a notes file of cleanup commands that she normally pastes one at a time.

A no-gap Docker Compose change to a Claude Enterprise MCP tunnel ends with a single chained command. It runs in the shell where `OLD` holds the first Compose project's name and `NEW` holds the second's:

```bash
docker compose -p "${OLD:?}" stop tunnel-client && docker compose -p "${OLD:?}" down &&
  sed -i."${NEW:?}" '/^COMPOSE_PROJECT_NAME=/d' .env && rm ".env.$NEW" &&
  printf '\nCOMPOSE_PROJECT_NAME=%s\n' "$NEW" >> .env && unset OLD NEW
```

In order, it stops the old tunnel client, removes the old project, deletes any earlier `COMPOSE_PROJECT_NAME` line from `.env`, appends the new name and clears both variables. She runs it only after the new proxy, the new tunnel client and the tool-call test have all passed.